**After the runner stops: getting at Claude's answer in Go**

*Question:* So I call the run method, Claude uses my tool a couple of times, and then what? When does the call come back, and how do I print the reply?

*Answer:* With the beta tool runner in the Anthropic Go SDK, `runner.RunToCompletion(context.Background())` continues until Claude gives its final response, then returns a `*BetaMessage` and an error. The message's `Content` is a `[]BetaContentBlockUnion`, so narrow each block to its concrete type with a switch on `block.AsAny().(type)` before you read a field such as `Text`.

```go
message, err := runner.RunToCompletion(context.Background())
if err != nil {
    log.Fatal(err)
}
for _, block := range message.Content {
    switch block := block.AsAny().(type) {
    case anthropic.BetaTextBlock:
        fmt.Println(block.Text)
    }
}
```

The case must name `anthropic.BetaTextBlock`, not `TextBlock`.